An enterprise customer might see the **Unverified** mark on open MCP Apps in Claude even though the vendor has a listing in the Anthropic Directory. This can happen when the customer connected through a separate URL that the vendor supplied for elevated permissions or tenant-specific configuration, while the public listing keeps safe defaults meant for everyone. Claude treats such a URL as a custom connector, one added by URL without Anthropic review. The arrangement itself is supported: offering a directory listing and a custom connector together.